**Another tool's `vault.yml` in the same repository**

Repositories can hold a secrets file called `vault.yml` that belongs to some other tool. For that reason, `ant apply`, the `ant` CLI command that creates Claude API resources from files, never takes the vault kind from a file name, even though it reads `environment_staging.md` as an environment by name. Your own `vault_staging.yaml` is affected the same way. To have it recognized, with CLI 1.34.0 or later, move it into the `vaults/` directory or add `type: vault` at its top level.